**Saving the HTTP exchange of a failing call to a file**

To study why a Claude API request from the `ant` CLI fails, capture the complete request and response. They are written to stderr when `--debug` is passed, so redirecting that stream stores them:

```bash
ant models list --format jsonl --debug 2> debug.log
```

If the error response itself needs another format or only some of its fields, `--format-error` and `--transform-error` handle that; they mirror `--format` and `--transform` (a GJSON path) but apply to errors.